After several rounds of tweaking, freelance illustrator Wanjiru finally has a prompt that makes Claude in Chrome sort her Google Drive just as she likes. She keeps it in a notes app and pastes it in each time.

The extension, available to paid subscribers, offers a tidier route: a skill, which here is a saved prompt she can call up again. Wanjiru asks Claude to save her prompt as a skill with a name like `drive-organize`, and includes her preferred folder names and file categories so that future cleanups match her system. Next time, she types "/" and selects it. If she still has the classic side panel of Claude in Chrome, the method differs: she clicks the shortcut icon below her prompt and saves it as a shortcut instead.